Telling a missing fact from a grader error, or an unreached passage from a timeout, takes evidence found in the transcript of the failed case. So when an eval hill-climb on a Claude-powered app stops gaining, every failing train case gets read until its cause is clear and is sorted among five buckets: artifact gap, grader disagreement, harness/infra, structural, variance. `/claude-api hillclimb` gives this job to a newly spawned analyzer subagent, isolated in the way the per-round analyzer is.